**How to start using Prophecy DataGPT in Claude**

Prophecy DataGPT is a plugin in the Claude marketplace. Prophecy's one-line description of it is "governed data work for business teams, right in Claude," with answers that can be checked and rerun.

1. **Add the plugin.** Its marketplace page offers an "Add to Claude" link. If your company manages connectors, your admin can add DataGPT for everyone.

2. **Create a Prophecy account.** Getting started is free, and you sign up for the account when you connect.

3. **Ask for data work in plain language.** Prophecy suggests trying "Reconcile this month's invoice export against payments in Snowflake and flag mismatches."

4. **Refine the request.** The suggested next prompt is "Count anything within $1 as a match, rerun, and share the unmatched list with my AP manager." It sets a rule, asks for a rerun and names a recipient in one sentence.

5. **Learn the tool names.** The plugin's listed tools all begin with `prophecy_`. They include `prophecy_add_connection`, `prophecy_attach_fabric`, `prophecy_ai`, `prophecy_ai_wait`, `prophecy_create_project`, `prophecy_create_pipeline`, `prophecy_create_tables_from_gem`, `prophecy_branches`, `prophecy_analyze_excel` and `prophecy_audit_chart`. Four more concern analyses: `prophecy_create_analysis`, `prophecy_analysis`, `prophecy_analysis_sources` and `prophecy_delete_analysis`.